**"chain does not resolve" in a Claude Code marketplace**

The error `renames.<name>: chain does not resolve` means a rename chain in `marketplace.json` has no valid endpoint. Either the names loop back on themselves, or the final name is neither `null` nor an entry in `plugins`. A cycle would look like this:

```json
"renames": { "formatter": "code-formatter", "code-formatter": "formatter" }
```

Maintainers catch such mistakes by running `claude plugin validate .` in their shell each time they edit the `renames` map.